The tax-season-organizer skill in Anthropic's small-business plugin limits its remaining-quarters division, the step that spreads estimated tax liability over the payments left in the year, to quarters that are still ahead. Quarters whose due dates have passed are not part of that split. If no quarters remain, the skill tells Claude to say that the balance is due with the return and to note the filing deadline.